**Limiting spend when an agent can start workflow runs**

Token use adds up across a workflow run in Claude Managed Agents (beta), since the run is a background program driving many agents and each agent spends tokens. Whenever the agent behind a session has dynamic workflows on, put a cap on that session as you create it. The cap is a session budget, written for example as `budget={"type": "limit", "max_list_cost": {"amount": "500", "currency": "USD"}}` in the Python SDK, where `"500"` means $5 because amounts are given in cents.